**Is there a Claude plugin command that can make me a dashboard I can just open in a browser?**

Yes. The Data Analyst plugin (named `data`) in Anthropic's GitHub repository anthropics/knowledge-work-plugins includes a skill called build-dashboard. You invoke it with a description of what you want and, optionally, a data source:

```
/build-dashboard <description of dashboard> [data source]
```

The result is a self-contained interactive HTML dashboard with charts, filters, tables and professional styling. It opens directly in a browser, and no server is required to view it. The plugin is primarily designed for Cowork, Anthropic's agentic desktop application, though it also works in Claude Code.